**Worked example: a commitment that comes back as zero**

Suppose an advisor using Anthropic's Claude for Financial Advisors plugin runs the /alts-brief skill for "the Harrington IRA", which in this example holds two drawdown funds. For each position the skill gathers name, manager, strategy and structure (drawdown commitment vs. evergreen/interval fund), then commitment, called-to-date and net asset value (NAV) with an as-of date for each, and the unfunded commitment still outstanding.

A trailing-12-month pull shows one fund's commitment as zero. The skill anticipates this: on some platforms, called-to-date, paid-in and total commitment are computed over the query window, so a short window can understate called-to-date or zero out a commitment.

The remedy is to match each figure to its window. Commitment, called-to-date, paid-in, unfunded, cumulative cash flows and performance metrics are pulled inception-to-date, and a field that stores the lifetime total is preferred to one computed across a window. The lookback window, ending at the advisor's cutoff date if there is one, is for recent activity only. NAV is the platform's latest. If two platforms carry the lifetime figure, Claude is to cross-check them and surface a disagreement rather than silently choose, and any windowed figure has its window stated.

With lifetime amounts in hand, commitment, called and unfunded are listed separately. Claude is told not to divide them into a "% funded" or reconcile them, since they are reported independently and division can exceed 100%. A paid-in percentage is included, with a citation, only if a platform reports it.

The brief also carries each position's contributions, distributions, subscriptions and redemptions, and notes which of the two funds holds the larger share of remaining unfunded commitment, because that fund is the likeliest to issue the next capital call.